`sshHostProgramsPreinstalled`, the Claude Desktop key that runs the remote server and Claude Code from `/usr/libexec/claude-desktop-ssh` on a Linux SSH host, has a side effect for deployments on Amazon Bedrock. While the key is set to `true`, users there can't resume a session that is saved on the host with the `/resume` command. Plan for this limit before turning the key on.